Listing campaigns, analyzing performance, exploring leads, reading conversations and saving AI-generated preferences all become possible for Claude once it can reach a user's outreach data directly. For people who run multichannel sales outreach on LGM, that direct data access comes from the La Growth Machine extension, whose Claude marketplace listing names those five capabilities.